Nadia, a developer at a translation agency, is planning an admin screen where staff can manage the notes kept for their agent. Before she sketches the buttons, she wants to know which actions the screen can offer and where the requests go.

The beta Memories API for Claude Managed Agents memory stores answers this with five operations on a memory, the individual entry held in a store: create, list, retrieve, update and delete. All five sit under one path:

```
/v1/memory_stores/{memory_store_id}/memories
```

Since `{memory_store_id}` is part of that path, every request names the store it works in. Create and list call this path as it stands, while retrieve, update and delete add `/{memory_id}` to identify one memory. Nadia's screen therefore maps to five calls, each built from the store's ID.